Helen manages a property rental office and reads through the messages her automated assistant acts on. They all look harmless, so she asks her IT contractor whether a human glance is enough to rule out trouble.

The contractor points her to Anthropic's guide "Zero Trust for AI Agents", which lists decision-making among the traits that make AI agents a security concern. An agent, a system that performs multi-step work with some autonomy, has to interpret instructions and choose how to accomplish its goals. According to the guide, this introduces ambiguity that attackers can exploit. It says: "An instruction that seems benign to humans might be interpreted by an agent in ways that enable very different outcomes." For Helen, a message that reads as innocent to her is therefore no proof that the agent will act on it as she expects.